Sisense MCP, a Claude marketplace connector for Sisense analytics, lets users explore what data they have to work with. From a conversation with Claude, a user can discover the data sources that their Sisense account can access. They can also inspect a data model, looking at its tables, its fields and the way those join together.